A sandboxed command that needs to write to its current directory and to /tmp has to be granted both explicitly, with `allowWrite: [".", "/tmp"]`. Without such a grant, or with an empty list, nothing is writable. To protect a location inside a writable area, it goes under `denyWrite`, which wins over the allow:

```json
{
  "filesystem": {
    "denyRead": [],
    "allowWrite": ["."],
    "denyWrite": ["~/sensitive-folder"]
  }
}
```

That allow-only write model belongs to Anthropic Sandbox Runtime (srt).